An AWS customer who wants prompts and responses not stored at rest after the API response is returned, apart from legal or misuse exceptions, is looking for Legacy zero data retention (Legacy ZDR). Where Anthropic is the data processor on AWS, the Anthropic account representative is the person who handles the request to turn it on. HIPAA readiness can be had in the same place once its platform requirements are met. The offering that supports both arrangements is Claude Platform on AWS.